**Design note: where schema enforcement happens in a Claude API integration**

This note covers a service that needs parseable JSON from Claude and may switch between models.

**Mechanism.** The service uses structured outputs, which extend the Messages API response format and tool parameter validation; they are not an extra tool. A response that finishes normally conforms to the JSON schema and can be parsed.

**Model coverage.** Structured outputs work on these models:

| Family | Versions |
|---|---|
| Claude Fable | 5, 5.1, 5.2 |
| Claude Mythos | 5, 5.1, 5.2 |
| Claude Opus | 5.6, 5.5, 5, 4.8; earlier 4.7, 4.6, 4.5 |
| Claude Sonnet | 5.6, 5.5, 5; earlier 4.6 |
| Claude Haiku | 5.5, 4.5 |

**Fallback path.** Claude Fable and Claude Mythos models offer no structured outputs in a CMEK organization, whether JSON outputs or strict tool use. For that combination the request builder drops `strict` and `output_config.format`, and the service validates output in code.

**Schema vocabulary.** Schemas draw on the supported types (object, array, string, integer, number, boolean, null) and on `enum`, `const`, `anyOf`, `allOf` and `$ref`/`$defs`. Time values can use the string formats `date-time`, `time`, `date` and `duration`. Addresses and identifiers can use `email`, `hostname`, `uri`, `ipv4`, `ipv6` and `uuid`.

**Tool limit.** On Claude Opus 5.6 and Claude Sonnet 5.6, the request builder keeps the number of tools with `strict: true` at 256 or fewer, the maximum for one request to those models.